**Q: How do I exempt Anthropic's IPs so our location policy stops blocking Claude's Microsoft 365 connector?**

These steps suit location and sign-in frequency policies, not device compliance policies:

1. In the Microsoft Entra admin center, under Conditional Access > Named locations, create an IP range location with every current IPv4 range, in full, from Anthropic's Outbound IP addresses list. Add any ranges Anthropic adds later.
2. Leave Mark as trusted location unchecked, so other policies using trusted locations aren't affected.
3. In the blocking policy, add the location under Conditions > Locations > Exclude, keeping existing exclusions for the Claude applications.
4. Save and wait a few minutes.
5. Have an affected member disconnect and reconnect Microsoft 365 in Customize > Connectors.

The exclusion lifts the policy for all members' connector activity.